A dog groomer is tired of posts that begin with gushing announcements and end in a wall of hashtags. Her approved campaign brief says the tone should be "casual and friendly."

Anthropic's small-business plugin includes the canva-creator skill, which gives Claude a fixed structure for social captions: hook → one product benefit → CTA (call to action) → 3-5 hashtags, "not 30." The voice must match the tone markers in the brief, so a brief that says "casual and friendly" should not produce corporate copy. Filler is ruled out as well. The skill names "Exciting news!" and "We're thrilled to announce" as lines to avoid, and it tells Claude to open with the value. Her captions should lead with a hook, cover a single benefit, ask for an action and close with three to five hashtags.